The Pursuit plugin for Claude, built for public sector sellers, has three product tools: `create-product`, `list-products` and `update-product`. It also has five filter tools, which are `list-filter-options`, `list-persona-filter`, `manage-persona-filter`, `list-authority-level-filter` and `manage-authority-level-filter`. One further tool, `invite-user`, appears in the same list of 24 on the plugin's Claude marketplace page.